Jonas does his daily work in Ghostty on a Mac. Yesterday he happened to run Claude Code in Terminal.app, and today a link from the alerts dashboard opened its session there, away from his usual setup.

The link is a Claude Code deep link, a `claude-cli://` URL whose handler launches Claude Code in a detected terminal emulator. On macOS, Claude Code remembers the terminal from your most recent interactive session and reuses it. The supported terminals are iTerm2, Ghostty, kitty, Alacritty, WezTerm and Terminal.app.

Since Jonas's latest interactive session was in Terminal.app, the handler picked that one. To switch back, he starts `claude` once in Ghostty, which makes it the terminal of his most recent interactive session. This remembering behavior is the macOS rule; Linux and Windows choose a terminal by their own orders of preference.